While trimming cloud resources, the maintainer of a recipe-planning app built on the Claude API wonders whether the workspace could stop writing to the company's bucket and keep its current retention arrangement.

It can't. The workspace is on Enterprise Frontier Safeguards (EFS), a beta offering that provides Zero Data Retention to eligible organizations. EFS requires customer-owned storage, a bucket in the customer's own cloud account that receives Sealed Safety Data (prompts, responses, and model reasoning encrypted in Anthropic's format). A workspace that stops using customer-owned storage leaves EFS.

A workspace on Anthropic-managed storage isn't on EFS, because Anthropic stores encrypted copies of its prompts and responses. The maintainer's decision therefore covers more than one cloud resource. Staying on EFS means the workspace keeps using customer-owned storage, and giving that storage up takes the workspace off EFS.